The `allowed_tools` parameter is the first thing to verify when the end-to-end tests of the Claude Agent SDK for Python give permission denied errors. The e2e-tests README advises confirming that it includes the necessary MCP (Model Context Protocol) tools. It also advises checking that tool names match the expected format, and its example of that format is `mcp__calc__add`.